**Seeing changes to an organization's allowed invite domains**

If the set of domains allowed for invites to an organization is edited, the Compliance API activity feed at `GET /v1/compliance/activities` holds the list from before the edit in `previous_value` and the list from after it in `current_value`. Each side is a string array, though it can be null or absent. Comparing the two arrays shows which domains were added or removed. The entry belongs to a `ClaudeOrganizationSettingsUpdated` activity and has the type `allowed_invite_domains`.